**Questions and answers: is INC-2037 in anthropics/oncall-kit a real incident?**

*What is the file?*
`test-fixtures/corpus/threads/INC-2037.md` is a markdown file in Anthropic's On-Call Kit repository, anthropics/oncall-kit. Its title line carries the label "FICTIONAL — test fixture".

*Did the events in it occur?*
They did not. The incident, the engineer named Kai Chen and the surrounding details are all invented, so the thread should not be cited as an account of a real outage.

*How is it written?*
It takes the form of a brief chat record. A bot opens with an alert, and the engineer then posts a first guess, the investigation steps, a root cause, a fix and a resolution. The final three messages show the style:

```
**Kai Chen**: root cause: canary skipped by pipeline bug; bad build went wide.
**Kai Chen**: fix: rollback; fixed pipeline gate.
**Kai Chen** [+44m]: metrics back to baseline. resolving. ✅
```

*What kind of project contains it?*
On-Call Kit places Claude in a team's incident channel. According to its README, Claude investigates when an alert fires and posts a first-pass diagnosis with a link behind every claim. A human decides what to do, and Claude then watches the fix land and writes down what was learned. The kit supplies playbooks, templates and a guided setup that drafts playbooks from a team's own incident history.

*Does Claude take part in this thread?*
It does not. The only two speakers in the fixture are alerts-bot and Kai Chen.

*What is the status of the repository?*
The README describes it as a reference implementation that is not maintained and is not accepting contributions. The fixture file carries an Apache-2.0 license identifier and a 2026 Anthropic PBC copyright notice.